# Shift log: resuming a Docker Compose MCP tunnel CA swap that hit the limit

*Claude Enterprise MCP tunnel, certificate authority (CA) created by setup. All commands ran on the first host, in the deployment directory.*

**14:05** Took over from the day shift. They printed and recorded the old CA fingerprint as step one, ran `sudo rm data/ca.crt data/ca.key`, and then setup stopped at the tunnel's limit of two certificates. The deletion is permanent, and the server certificate can't be renewed until setup passes.

**14:10** Traffic looks normal, which proves nothing. The proxy keeps serving its current certificate until expiry, and the daily renewal wouldn't report this until 30 days before then. The setup error has to be corrected now.

**14:20** The Owner sees two unrevoked entries under **Certificates**, one of them expired, which still counts. Checked the cases in order. A partway replacement continues without making room only if setup didn't stop at the limit, and ours did. There is a single first host, so removing an install doesn't apply. That leaves revoking an unused certificate.

**14:35** Room made. Not restarting the procedure: after a stop at the limit, work resumes at **Run setup** with the fingerprint already on record.

```bash
(
  printf 'Setup token: '; read -rs API_TOKEN; echo
  export API_TOKEN
  docker compose run --rm -T -e API_TOKEN setup </dev/null
)
```

Pasted the token at the prompt. Setup writes its CA and the proxy's server certificate to `data/` (it would keep a CA found there). The log ended with `init completed successfully`.

**14:40** Checked that the stored CA signed the stored server certificate.

```bash
sudo openssl verify -no-CApath -no-CAstore -CAfile data/ca.crt data/tls.crt
```

It printed `OK`, so continuing. On any other output I would have revoked nothing.